Halfway through moving a museum's audio-guide script generator to a newer Claude model, a developer gets sent off to build a quality check first. When the check is ready, he wonders whether he has lost his place and must start the move again from a fresh command.

He has not. His session began in the claude-api skill's `/claude-api migrate`, which led into `/claude-api build-eval` to create an eval: test inputs, a runner and a grader. Normally build-eval ends by pointing to a follow-on workflow, but when `/claude-api hillclimb`, `/claude-api cost-optimize`, `/claude-api latency-optimize` or `/claude-api migrate` sent the user there, it does not point onward. It first finishes making the eval durable, which is the decision about whether to commit it to the repo, and then returns to the workflow that called it. For him, that means answering the commit question and then continuing the migration.